"Can we get at the standard financial reports from Claude, or only individual records?" A financial analyst puts this question to a colleague while preparing a review of what the company owns and owes, how cash moved, and what it earned. Their data sits in the Campfire ERP, the company's enterprise resource planning system.

The Campfire integration for Claude includes three tools named for financial statements: `balance_sheet`, `cash_flow_statement`, and `income_statement`. Their names line up with the three reports in the analyst's review, which are the balance sheet, the cash flow statement and the income statement. They appear among the 12 tools on the Campfire listing in the Claude marketplace, next to nine others such as `get_accounts` and `get_transactions`.

The analyst can confirm the names at claude.com/marketplace/plugins/campfire, where the "Add to Claude" link is also found.